An export manager holds weekly calls in English with suppliers who read Chinese, and asks the company's developer to show translated text in their Zoom-based Windows app. The Zoom plugin's Windows Meeting SDK example covers this language pair with four calls on `IClosedCaptionController`, the caption interface. It starts live transcription (automatic speech-to-text), sets the spoken language to 0 (English), sets the translation language to 1 (Chinese), and enables receiving the original spoken-language content, in that order. After every call it compares the returned `SDKError` with `SDKERR_SUCCESS`. A failure prints an error, and the function moves on to the next call.

```cpp
// g_captionController is the IClosedCaptionController*
SDKError err;

err = g_captionController->StartLiveTranscription();
if (err != SDKERR_SUCCESS) {
    std::cerr << "Failed to start transcription: " << err << std::endl;
}

err = g_captionController->SetMeetingSpokenLanguage(0);
if (err != SDKERR_SUCCESS) {
    std::cerr << "Failed to set spoken language: " << err << std::endl;
}

err = g_captionController->SetTranslationLanguage(1);
if (err != SDKERR_SUCCESS) {
    std::cerr << "Failed to set translation language: " << err << std::endl;
}

err = g_captionController->EnableReceiveSpokenLanguageContent(true);
if (err != SDKERR_SUCCESS) {
    std::cerr << "Failed to enable spoken language content: " << err << std::endl;
}
```